# Leaving the JWT App Type behind

Zoom deprecated its JWT App Type in June 2023. The zoom-oauth skill, a reference skill for Zoom authentication in the partner-built Zoom plugin (GitHub repository anthropics/knowledge-work-plugins), describes the situation this left: developers can no longer create JWT apps, and the existing ones continue to work but will eventually be sunset. The skill names two destinations. Server-to-Server (S2S) OAuth is the one for server-to-server automation, and its migration path calls the S2S OAuth with Redis example the "Modern replacement". User OAuth is the other option.

A team moving to OAuth has to think about scopes, the permissions an app asks for. The skill explains that a scope's level determines who can grant it. When a scope has no suffix it is user-level, and any user can authorize it. The `:admin` suffix restricts authorization to people with an admin role. The `:master` suffix requires the account owner and applies to multi-account arrangements. An app that requests an `:admin` scope therefore needs an admin to authorize it, not just any user.

Security is the second area to plan. The skill lists three measures for securing a Zoom OAuth implementation. PKCE (Proof Key for Code Exchange) secures public clients, meaning apps that cannot keep a secret. The state parameter protects against CSRF (cross-site request forgery). Token encryption at rest protects the tokens that the app stores. The skill also sends JWT migrators to its token lifecycle guide, noting that token behavior is different.